Between job sites, a developer of construction scheduling software searches old Claude chats on his iPhone. The app is on version 1.260801 because he has put off updates. His company uses Claude Enterprise with its own encryption key, and he wants to know whether an older app changes anything.

It does for chat search. In Claude for iOS earlier than 1.260916, chat search sends the typed terms in the request URL, so they might be recorded in logs outside the organization's customer-managed encryption key (CMEK).

Updating Claude for iOS to 1.260916 or later keeps chat search terms out of the URL. The update addresses chat search. Boxes that look up projects, artifacts, or members by name, including the search panel in the mobile apps' side menu, also send typed terms in the request URL. Claude for Android has a different cutoff, 1.261123.